# Worked Example: A Small Labeled Dataset in scVI and scANVI

Suppose an AnnData object `adata` holds 8,000 cells from several batches and has a `cell_type` column. The steps below apply the troubleshooting guide of the scvi-tools skill in the Bio-Research plugin (Anthropic's repository anthropics/knowledge-work-plugins).

**Step 1: size the model.** The guide treats fewer than 10k cells as small data and suggests a smaller model. Its larger configuration, `n_latent=30, n_layers=2`, is one that data above 100k cells can use.

```python
model = scvi.model.SCVI(adata, n_latent=10, n_layers=1, dropout_rate=0.2)
```

**Step 2: validation loss starts to rise.** That pattern is overfitting, which the guide traces to excess complexity or too much training. Two of its three fixes, `dropout_rate=0.2` and `n_layers=1`, are already in place, so early stopping remains.

```python
model.train(early_stopping=True, early_stopping_patience=10)
```

**Step 3: biological signal has disappeared.** The guide calls this over-correction, where the model removes too much variation. Its options are scANVI with cell type labels, lower capacity at `n_latent=10`, or categorical covariates instead of `batch_key`. Since labels exist here, scANVI is built from the scVI model.

**Step 4: scANVI transfers labels poorly.** The guide's remedy is to inspect the label distribution, mark cells whose `prediction_score` is below 0.5 as "Unknown", and train scVI (`scvi_model` in this code) longer before scANVI.

```python
print(adata.obs['cell_type'].value_counts())
adata.obs.loc[adata.obs['prediction_score'] < 0.5, 'cell_type'] = 'Unknown'
scvi_model.train(max_epochs=300)
scanvi_model = scvi.model.SCANVI.from_scvi_model(scvi_model, labels_key="cell_type")
scanvi_model.train(max_epochs=100)
```